A developer who wonders how much context a collection of Skills consumes before Claude has used any of them can count just two items per Skill: its name and its description. Those two fields are the metadata of an Agent Skill, the only part loaded up front. The instructions in `SKILL.md` stay unread until the Skill is relevant to the work at hand, and Claude opens the Skill's other files only if the task calls for them.